**I got "Command blocked by security hook" while running the Autonomous Coding Agent Demo. My guess is that's the security setup doing its job and not a bug. Is that correct?**

That's correct. In the Autonomous Coding Agent Demo, the `autonomous-coding` quickstart in Anthropic's anthropics/claude-quickstarts repository, this message means the agent tried to run a command that is not in the allowlist, the list of bash commands the demo permits. The README describes this as the security system working as intended.

If the command is actually needed, add it to `ALLOWED_COMMANDS` in `security.py`. The allowlist is one of three layers in the demo's defense-in-depth security approach. The other two are an OS-level sandbox for bash commands and a restriction of file operations to the project directory.